**Expressing "not applicable" without omitting a field**

A finding may have no recommendation yet, and a schema with optional keys would leave the model to guess whether to omit it. The Claude Cookbook vulnerability detection agent (April 22, 2026, Claude Agent SDK for Python, running `claude-opus-4-7`) avoids that guess. All keys are mandatory, which is meant to keep fields from vanishing silently, and absence is written as `null`. A nullable field is declared this way:

```python
"file": {"type": ["string", "null"]},
```

Five of the six finding fields use this type, with `severity` left non-nullable. The pattern defines the notebook's `REPORT_SCHEMA`.